# Troubleshooting: getting file or skill content from the Anthropic TypeScript SDK

**Symptom: a beta file call returns a metadata object, but you wanted the file's content.**
Two GET methods exist for one file under `client.beta.files`. `retrieveMetadata(fileID, { ...params })` calls GET /v1/files/{file_id} and returns `BetaFileMetadata`. The content comes from `download(fileID, { ...params })`, which calls GET /v1/files/{file_id}/content and returns a `Response`. The `upload({ ...params })` method, a POST to /v1/files, also returns `BetaFileMetadata`, and `list({ ...params })`, a GET on /v1/files, returns a `BetaFileMetadataPageCursor`.

**Symptom: `client.skills.versions.download` cannot be found.**
The non-beta `client.skills.versions` resource has no download method. Use the beta namespace, where `client.beta.skills.versions.download(version, { ...params })` calls GET /v1/skills/{skill_id}/versions/{version}/content and returns a `Response`.

**Symptom: `retrieve` on a beta skill version does not return a `Response`.**
That is expected. `client.beta.skills.versions.retrieve(version, { ...params })` calls GET /v1/skills/{skill_id}/versions/{version}, without the /content suffix, and returns a `BetaSkillVersion`.

**Symptom: you pass the skill ID to a method that works on one version.**
Check the first argument. The methods `retrieve`, `delete` and `download` take the version, and `delete` returns a `BetaDeletedSkillVersion`. The skill ID belongs first in `create(skillID, { ...params })`, which posts to /v1/skills/{skill_id}/versions and returns a `BetaSkillVersion`, and in `list(skillID, { ...params })`, which returns a `BetaSkillVersionsPageCursor`.

These calls show the working forms, with `client` as the SDK client and `params` as each call's parameter object:

```ts
const meta = await client.beta.files.retrieveMetadata(fileID, { ...params });           // BetaFileMetadata
const fileContent = await client.beta.files.download(fileID, { ...params });            // Response
const skillContent = await client.beta.skills.versions.download(version, { ...params }); // Response
```